When a pilot project at a hospital supply distributor ends, Yuki needs to take its workspace off a trace export's list while leaving the export and every other entry alone.

Remove a Telemetry Destination Workspace, in the Claude API, handles that. A telemetry destination is an OpenTelemetry destination registered for an organization, and this request removes one workspace from its workspace list:

```
DELETE /v1/organizations/telemetry_destinations/{destination_id}/workspaces/{workspace_id}
```

The full path matters. A `DELETE` sent to `/v1/organizations/telemetry_destinations/{destination_id}` alone deletes the destination together with its workspace list. With `/workspaces/{workspace_id}` on the end, only that single entry goes. Yuki can confirm the result by listing the destination's workspaces with `GET /v1/organizations/telemetry_destinations/{destination_id}/workspaces`.